**Per-model facts and platform-wide references on Claude Platform**

Some information on Claude Platform belongs to a single model. Claude Mythos 5, released June 9, 2026 and open only to organizations verified through Anthropic's verification programs, has a 1M-token context window, a 128K-token maximum output and the Claude API model ID `claude-mythos-5`. Other questions span the model lineup, and three references handle them.

*Naming.* A model ID is the string that identifies a model on a given platform, and it can vary: Amazon Bedrock knows Claude Mythos 5 as `anthropic.claude-mythos-5`. IDs are one of three naming concepts, alongside aliases and pinned snapshots. A developer who needs to understand how these work turns to "Model IDs and versioning" (https://platform.claude.com/docs/en/about-claude/models/model-ids-and-versions).

*Cost.* A headline price such as $10 input and $50 output per million tokens for Claude Mythos 5 is only the base rate. Batch discounts and prompt caching rates sit in the full price list on the Pricing page (https://platform.claude.com/docs/en/about-claude/pricing). Batch API requests are 50% off. Cache reads have no single rate: they cost 10% of the base input price on Claude Mythos 5, but 2.5% on Claude Mythos 5.2, the current Mythos model.

*Lifecycle.* "Model deprecations" (https://platform.claude.com/docs/en/about-claude/model-deprecations) is not limited to models that are being phased out. Its scope is every Claude model, and for each it gives two things: the lifecycle status and the retirement commitment. Claude Mythos 5 illustrates the pair, with a status of "Active (verification required)" and a retirement date not sooner than June 9, 2027.